The Salesforce Headless 360 MCP Server, a Beta Service listed in the Claude marketplace on claude.com, has four tools named under the Tools heading of its listing. In the order shown there, they are:

- `describe`
- `discover`
- `dispatch`
- `dispatch_readonly`

The server as a whole is described in the listing as giving teams access to Customer 360 data and Salesforce capabilities without leaving the chat.